Twenty pages is the most that Claude is told to read in its first pass over a PDF it is about to annotate. The text of that opening page range comes from a `get_text` command sent through the `interact` tool, and the purpose is to read the content ahead of suggesting markup. In the PDF Viewer plugin's `/pdf-viewer:annotate` command, from the anthropics/knowledge-work-plugins repository, this is called the Understand step.